A role-based bundle is a group of Agent Skills assembled for one organizational role. Its job in an enterprise deployment is to keep each user's active Skill set focused. The membership rule is narrow: a bundle should include only those Skills that are relevant to the role's daily workflows. Focus matters because each Skill's name and description compete for attention in the system prompt, and with too many Skills active, the right one might not get selected.